**My understanding is that claude-code-action's permanent ban is aimed at people who show a pattern of breaking the rules. Have I got that right?**

That is correct. Permanent Ban is the fourth and last enforcement level in the Code of Conduct of Anthropic's anthropics/claude-code-action repository, and it applies to someone demonstrating a pattern of violation of community standards. The code says this includes sustained inappropriate behavior, harassment of an individual, or aggression toward or disparagement of classes of individuals. The consequence is "A permanent ban from any sort of public interaction within the community."